Sana maintains a Ruby chat client for her company's logistics team and has invented her own strict rule for which tool labels it accepts. Now it refuses a partner's server whose labels look perfectly reasonable. The Model Context Protocol (MCP) has its own specified format for tool names, and that format is the standard to check against. The best practices in the Ruby version of the "Build an MCP client" tutorial make two points. Tool names can be validated according to the format MCP specifies, and a tool name that conforms to that format should not fail validation by an MCP client.

For Sana, this means replacing her private rule with a check based on the MCP format, so that her client accepts any conforming name. If the partner's tool names conform, the rejection is a fault in her client's validation, not in the server.